**Q: Does every integration need rework for preserved thinking on the Claude API? Ours only ever appends messages.**

No. On models with preserved thinking, such as Claude Fable 5.1 and Claude Opus 5.5 and later, the API checks that the `system` prompt, `tools` and messages before each `thinking` block match what produced it. Integrations that change nothing already sent, even indirectly, never notice the check.

Confirm it by replaying a slice of captured conversations. If the slice replayed thinking on most turns and no thinking blocks were dropped, your harness needs no changes, and "no changes recommended" is a successful result. Both conditions matter, because a slice that rarely sent thinking back has barely exercised the check.